**Where a reply's content lives in the TypeScript Agent SDK**

To read an assistant reply's `content`, `model`, `id`, `stop_reason` or `usage`, look inside the `message` field, which holds an Anthropic SDK `BetaMessage`. The wrapper around it always has `uuid`, `session_id` and `parent_tool_use_id` (a string or `null`). It may also have `error`, `aborted`, `agent_id`, `timestamp`, `context_usage`, `usage_report`, `user_message_uuid`, `user_message_uuids`, `resume_reason` and `supersedes`. That wrapper is marked `type: "assistant"`, and its TypeScript type is `SDKAssistantMessage`.

```typescript
if (message.type === "assistant") {
  console.log(message.message.model, message.message.usage);
}
```